**Our self-hosted GitHub instance only has an address on our internal network. Everyone on the team can reach it, so I assumed Claude's pull request reviews would work too. Is that right?**

No, access from inside your network isn't enough. Code Review for Claude Code, which analyzes pull requests and comments on the lines where it finds issues, connects to a self-hosted GitHub Enterprise Server (GHES) over the internet. The GHES hostname therefore has to resolve to a publicly routable IP address. Internal and private network addresses won't work.

Attempting setup with a private address produces the error "Public cannot be private." Change DNS or your network configuration so the hostname resolves to a public IP, then try again. Code Review is offered on Team and Enterprise plans, except for organizations with zero data retention enabled.